**I'm in sales and send a lot of NDAs. I heard the claude-for-legal Commercial Counsel plugin isn't just for lawyers and that I could use it too. Is that true?**

Yes. Anthropic's Commercial Counsel plugin lists sales and business development (BD) as one of its four roles, with self-serve NDA triage before pinging legal as the primary workflow.

The other three roles have their own workflows. Commercial counsel use it for vendor agreement review, escalation routing and stakeholder summaries. Contracts managers and paralegals use it for NDA triage, renewal tracking and first-pass review. Procurement gets renewal awareness and receives stakeholder summaries. Whoever runs it, the plugin's outputs remain drafts for attorney review.